**`onRecordingChange`, `onShareContentChange` and `receiveSharingChannelReady` (Zoom Meeting SDK Web Client View)**

`onRecordingChange`, `onShareContentChange` and `receiveSharingChannelReady` are three events in the Zoom Meeting SDK Web Client View, the full-page meeting interface driven by the global `ZoomMtg` singleton. The first reports recording status, the second reports share content, and the third fires once the sharing channel is ready. Each is subscribed to by passing its name and a callback to `ZoomMtg.inMeetingServiceListener`.

```javascript
ZoomMtg.inMeetingServiceListener('onRecordingChange', (data) => {
  console.log('Recording status:', data);
});

ZoomMtg.inMeetingServiceListener('onShareContentChange', (data) => {
  console.log('Share content:', data);
});

ZoomMtg.inMeetingServiceListener('receiveSharingChannelReady', (data) => {
  console.log('Sharing channel ready:', data);
});
```